**Deployment (Claude Managed Agents)**

A deployment in Claude Managed Agents bundles the agent, the environment, the vault and the initial user message together with a cron schedule. Its sessions start themselves on Anthropic infrastructure, so the deployment takes the place of a host process. In Anthropic's Sentry triage quickstart, which schedules an agent to rank Sentry issues, nothing runs on the user's machine after `deploy.py`.